Where does a project's `chan_` ID show up after a call about its tags? For a claude.ai project in the new projects experience, as opposed to a classic project, the response from Claude Platform's project tag endpoints (beta) includes that ID. Code that processes the response reads it from the field named `claude_project_id`.